A developer of a meal-planning app can't tell why calls to Claude behave oddly in staging. So far the workaround has been to scatter `console.log` statements around every request.

The Anthropic TypeScript SDK has logging built in, and its log level can be set in two ways. One is the `ANTHROPIC_LOG` environment variable, which needs no code change. The other is the `logLevel` client option:

```typescript
const client = new Anthropic({
  logLevel: "debug" // Show all log messages
});
```

When both are present, the client option overrides the environment variable. If `logLevel` is already set in the app's code, changing `ANTHROPIC_LOG` in staging won't alter the level.

These log messages are intended for debugging only. Their format and content may change between SDK releases, so the developer should read them to diagnose the staging problem and avoid building features that parse their text.